When a regional chess tournament finishes a round, its app asks an agent to annotate every game at once. Some calls bounce, and the developer's loop fires them again immediately, which produces more bounces.

Those responses are HTTP 429 with the error type `rate_limit_error`. In Claude Managed Agents (beta), that pair means too many requests have been made. The timing for the next attempt does not have to be guessed: the client should check the rate limit headers on the response and wait accordingly.

Managed Agents endpoints have per-organization limits on requests per minute, separate from the token limits of the Messages API. Model inference inside a session still draws on the organization's standard ITPM/OTPM token limits.

For the tournament app, the loop should spot status 429, read the rate limit headers, hold that game's request, and resend it at the time they indicate.